A regional sales manager spends her mornings in Claude drafting plans, but every few minutes she flips to another browser tab to check what her team is saying in their workplace chat. Her company uses RingCentral Team Chat, and she wants to stop bouncing between the two windows.

RingCentral Chat, a plugin listed in the Claude marketplace, addresses this. It connects Claude to RingCentral Team Chat so that daily workplace communication, team management and workspace organization can happen from within Claude, without switching tabs. Its listing describes the purpose as staying on top of team communications and collaborating in RingCentral Team Chat directly within Claude. To set it up, she opens the RingCentral Chat listing in the Claude marketplace and selects "Add to Claude." The integration is currently in Beta.